# Proposal response: S3 Object Lock for our Enterprise Frontier Safeguards bucket

**Proposal.** An engineer wants to turn on S3 Object Lock for the Amazon S3 bucket that our Claude Platform workspace uses as customer-owned storage with Enterprise Frontier Safeguards (EFS, beta). The goal is to stop someone from accidentally destroying versions under `slab/`.

**Decision.** Rejected.

**It breaks the bucket's checks.** A bucket with Object Lock on fails **Test setup** and also fails the check that Anthropic runs once a day. Adding a lifecycle rule that expires or archives objects has the same result. The lifecycle rules should be changed only by setting `ReviewExpiryDays`.

**The `slab/` versions already have a guard.** The bucket policy's `NobodyHardDeletesSlabVersions` statement denies `s3:DeleteObjectVersion` under `slab/` to all people and roles, ours and Anthropic's alike. Only the lifecycle rules can permanently delete a version there. The guarantee depends on two conditions: versioning is on, and the statement remains in the policy.

**Routine deletes are gradual.** On Claude Platform, Anthropic deletes objects under `slab/` and `media/` through the maintenance role. It waits to delete a `slab/` object until everything inside has passed its retention period. Even then the role only adds a delete marker, and the lifecycle rules permanently delete the old version at least 3 days later.

**Actions.**
- Leave Object Lock off.
- Keep versioning on.
- Flag any infrastructure change that edits or drops `NobodyHardDeletesSlabVersions`.
- Note that the statement protects `slab/` only, so this reasoning doesn't extend to `media/`.